**People, handbook, investigation, workflow and integration settings**

Five groups in the practice profile of Anthropic's employment-legal plugin (anthropics/claude-for-legal) cover contacts and operations. People lists HR partners, the people team lead, outside counsel, the escalation chain and the investigation sponsor. Handbook holds the handbook file path, the state supplements approach and review cadence. Investigation preferences cover privileged labeling, interview protocol and audience-specific summary templates. Workflow covers matter workspaces, leave tracker cadence and expansion project paths. Integrations records HRIS, Slack and document storage status, with fallbacks.